Months of work on elaborate architectures with many cooperating LLM agents ended, for some teams Anthropic observed, in the discovery that one agent with better prompting delivered equivalent results. As of January 23, 2026, Anthropic's assessment was that multi-agent designs were frequently used where a single agent would have done better, with the caveat that the balance keeps shifting as models improve. Both the observation and the caveat appear in Anthropic's article "Building multi-agent systems: When and how to use them."